The same proxy warning is routine on one deployment of a Claude Enterprise MCP tunnel and a reason to investigate on the other. Docker Compose logs it per request, which is fine as long as `peer_addr` matches the `tunnel-client` container's address. Under Helm, it shows that a connection came from somewhere besides the pod's tunnel client, so verify that the network plugin enforces NetworkPolicy and that `networkPolicy.ingress.enabled` is set to `true`. The warning's text is `connection from a non-loopback address`.